**Where `permissions.denyInsteadOfPrompting` can be set**

`permissions.denyInsteadOfPrompting`, the Claude Code key that denies tool calls that would otherwise prompt, works from user settings, managed settings, and `--settings`. A repository can't set it for you. The value `false` is the same as leaving the key unset, so calls are still denied if another of these sources sets `true`. Claude Code v2.1.319 or later is required.